# Comparing Mintlify's Three Claude Deployments

Mintlify, a developer documentation platform that serves Coinbase, HubSpot and Perplexity among others, runs Claude in three different roles, according to Anthropic's case study. The roles differ in whom they serve, what they produce and how long they took to set up.

| | Documentation assistant | Maintenance agent | Claude Code |
|---|---|---|---|
| Serves | Developers reading customers' docs | Customers maintaining docs | Mintlify's own engineers |
| Output | Answers to questions | Pull requests | Features, refactors, debugging, tests |
| Setup time | Two weeks, prototype to production | 3-4 weeks, versus a typical 7-8 | Same day |

The assistant, built on Claude Opus 4.5, was included on every Mintlify documentation site when the case study was written. It answered natural language questions from documentation, code examples and live API schemas, fetching those schemas through tool use so that replies matched the current state of each customer's product. Most of its two-week build went to prompt engineering and the context pipeline, since the Claude API integration was straightforward.

The maintenance agent works from the repository side. It watches code repositories and automatically generates a pull request on detecting drift between code and docs, for example a changed API endpoint whose old version the documentation still references. Analyzing codebases and handling git operations accounted for its longer build. One enterprise customer reported 43 outdated code examples found and fixed in the first month.

Claude Code, the internal deployment, needed no implementation work: engineers installed it and began using it for daily development.